Mei, a researcher, clones a lab repository containing an `AGENTS.md`, starts Claude Code, and sees no message from any plugin about it. She wants to confirm whether it was loaded.

The built-in agents-md mod, in its default mode `claude-md-or-agents-md`, names the files it loaded only in the debug log, through `$.ui.log` with `to: "debug"`, and writes nothing in the transcript. The line reads:

```
no CLAUDE.md found; AGENTS.md loaded: <paths>
```

It appears once, and again after a move to another project root.

The mod may also have stood down. In this mode its `prompt.context` hook adds nothing when the project has a `CLAUDE.md` of its own. The hook looks among the instruction files handed to it and, failing that, walks `$.fs.ancestors`, so a `CLAUDE.md` that the engine loaded and then withheld still counts.